# Worked example: budgeting study time on Claude Academy before a rollout

An engineering manager has ten hours to study before introducing Claude Enterprise to her department. She builds a plan from the durations listed on Claude Academy.

**Step 1: the rollout course.** Under "Learn the products" she finds "Deploying Claude Enterprise with confidence: The five decisions that shape your rollout". It has 14 lessons and 1 quiz, takes 2.5 hr and offers a completion badge. Running total: 2.5 hr.

**Step 2: introductory courses.** The "Start your journey" group has five options, all with one quiz and a completion badge:

| Course | Lessons | Duration |
|---|---|---|
| Claude 101 | 13 | 2.5 hr |
| Claude Code 101 | 12 | 1.5 hr |
| Introduction to Claude Cowork | 14 | 2.5 hr |
| Introduction to Claude Tag | 11 | 2.5 hr |
| Claude Platform 101 | 13 | 1.5 hr |

All five would cost 10.5 hr, which exceeds her budget on its own. She selects Claude 101, Claude Code 101 and Claude Platform 101 for 5.5 hr. Running total: 8 hr.

**Step 3: one more course.** "The AI-native SDLC playbook" (SDLC is short for software development life cycle) is also under "Learn the products". Its 14 lessons take 1.5 hr. Final total: 9.5 hr.

**Result.** The plan has five courses but only four badges, because the SDLC playbook is listed with neither a quiz nor a completion badge. Swapping it for Introduction to Claude Cowork or Introduction to Claude Tag would yield a fifth badge but raise the total to 10.5 hr.